For `expiresInSeconds`, the Claude Java SDK builder method that sets when a Claude Files API upload expires, valid values are whole numbers of seconds from 3,600 (1 hour) to 7,776,000 (90 days). A value such as `86400L` falls inside that range. The count begins at the upload and can't be changed later, and setting it does not guarantee deletion. Use it through `client.files()` with no beta header on SDK 2.56.0 or later.

```java
FileUploadParams params = FileUploadParams.builder()
    .file(Paths.get("/path/to/doc.pdf"))
    .expiresInSeconds(86400L)
    .build();
```